A collapsible "see the reasoning" drawer was on the roadmap for a chess-coaching site built with Claude Managed Agents. The developer subscribed to the agent's thinking on the stream, and the drawer opens on cue but never fills.

```python
stream = client.beta.sessions.events.stream(
    session_id=session.id,
    event_deltas=["agent.thinking"],
)
```

This Python SDK call enables live previews for `agent.thinking`, and for that type the stream sends only an `event_start`, meaning that thinking has begun. No `event_delta` events follow it. Waiting for the end does not help, since the buffered `agent.thinking` event that concludes the preview holds no thinking content either. The event reports progress and has nothing to read out.

What the site can build from it is an indicator, such as "Coach is considering the position", shown at `event_start`. Adding `agent.message` to the list previews the coach's reply text.